If a product created a vault for Alice on Monday and one for Bob on Friday, Bob's vault comes ahead of Alice's when the Claude Managed Agents (beta) vaults are retrieved, and older vaults may fall on later pages. Credentials within a vault are returned the same way. This newest-first, paginated behavior belongs to the list operations for vaults (per-user credential collections) and for vault credentials.